**Q: Our store assistant has a router up front that hands off to one agent per domain. It works, mostly. What would Anthropic's commerce reference do differently?**

The `anthropics/commerce-agents` reference uses one model per conversation and packages procedures as skills, replacing a router or one agent per domain. The code is `stream_turn` in the role's `orchestrator.py` (the role being shopping or merchant), `SkillRegistry` in `commerce_common/skills.py`, and the role's `skills/` directory.

A related pattern concerns rule placement: each rule sits at the layer matching how often it applies. A rule needed on most turns doesn't belong in a skill, and one tool's rule doesn't belong in the prompt. The commerce-builder plugin's commerce-architecture skill covers both patterns, and `/review-commerce-agent` lists them in its conversion table.